Steering mid-task in Claude Cowork means watching Claude's plan and progress as it works and interrupting when it goes off track, for example with the wrong source, the wrong format, or the wrong tone. There is no need to wait for Claude to finish and then start over. Cowork is built for course corrections, and the cost of a redirect is low.